**Pointing a request at the newest release of an Anthropic Skill**

Selecting a pre-built Agent Skill in the Claude Messages API means answering three questions: who manages it, which Skill it is, and which release to run. For the PowerPoint Skill, the manager is Anthropic, expressed as `type: "anthropic"`. The identifier `"pptx"` goes in `skill_id`. To get the most recently published release, the entry uses `version: "latest"`. All three answers form one object in the `skills` list of the `container` parameter, which determines the Skills available to Claude. In the Python SDK:

```python
container={
    "skills": [{"type": "anthropic", "skill_id": "pptx", "version": "latest"}]
}
```